**Q: When Claude says something won't fit in my deadline, should I drop it? Curious what hackathon winners did.**

Alexis Chapellier, who took second place in the Built with Opus 4.7 hackathon with Wrench Board, didn't drop it. "During the hackathon, Claude told me several times that this or that wouldn't fit in the time available. In reality, I had plenty of time," he said. "You have to know how to tell it, I'm going to try anyway." His advice was to go deep in the brainstorm and push back on the model. He uses Superpowers, a skills framework integrated into Claude that structures the brainstorm-then-plan steps. He starts in Claude Design, then hands off to Claude Code with the built-in button that shares the project directly.